**Annotated function: letting the context window set the length of Claude's output**

A model's context window is finite, so the larger the input, the less room is left for output. The Claude Messages API removes the need to compute that remainder. Request a large `max_tokens`, and if the window fills first, the response stops with `model_context_window_exceeded`.

```python
def longest_answer(client, prompt):
    response = client.beta.messages.create(               # (1)
        model="claude-opus-5-6",
        messages=[{"role": "user", "content": prompt}],
        max_tokens=20000,                                 # (2)
    )
    count = response.usage.output_tokens                  # (3)
    match response.stop_reason:
        case "model_context_window_exceeded":             # (4)
            print(f"{count} tokens, context limit reached")
        case "max_tokens":                                # (5)
            print(f"{count} tokens, max_tokens reached")
        case _:                                           # (6)
            print(f"{count} tokens, natural completion")
    return next((block.text for block in response.content if block.type == "text"), "")
```

1. The pattern calls `client.beta.messages.create` in the Anthropic Python SDK.
2. This call doesn't stream, and the Python SDK requires streaming for `max_tokens` above about 21k. The value 20000 stays under that threshold.
3. `usage.output_tokens` reports how many tokens were generated, whichever branch follows.
4. Claude produced as many tokens as the window allowed, given the size of the input. No input token count was needed. Treat the text as truncated.
5. The output reached exactly the requested number of tokens.
6. Remaining values are treated as a natural completion.

Branch 5 invites a follow-up request that asks Claude to continue, and one condition changes how that works. With Resumable Messages, a beta feature in which a turn can span several requests, the incomplete block is left out of `content`. Stitching text together by hand can then lose some of it. A request that enables the feature follows the Resumable Messages steps for both `max_tokens` and `model_context_window_exceeded`.